**The variance-commentary skill in anthropics/financial-services always uses a 5% cutoff, correct?**

No, 5% is only part of the default. The skill tells Claude to use the materiality threshold that the firm provides, which is the size of variance at which a line gets commentary. The default is "5% of the line or a fixed floor, whichever is greater." Under that default two amounts are compared, 5% of the line and the fixed floor, and the larger one becomes the threshold. On a small line where 5% comes to less than the floor, the floor applies. On a large line where 5% exceeds the floor, the 5% figure applies. The variance-commentary skill belongs to the month-end-closer plugin in Anthropic's repository.